**Guidance, not access control, for code-only tools**

A tool handler that assumes every call comes from a code execution script has a gap. On the Claude API, marking a tool for programmatic tool calling strongly guides a model such as `claude-sonnet-5-6` to call it from code, but the API does not hard-block a direct call. The handler should therefore cope with a direct `tool_use` for each tool the client defines. The setting involved is `allowed_callers`, which shapes the tool's presentation to Claude and is validated against `tool_choice`. Relying on it as a security boundary is a mistake, even with the value `["code_execution_20260120"]`.